Two roommates both bought Claude subscriptions on Claude for Android, and both want a refund. Farah's subscription is still running, while Daniel's is no longer active and he is questioning an old charge. Each contacts Claude's Support team, but they bring different things.

For Farah's active subscription, the Support team needs to check her eligibility before helping with a refund. She should put any relevant details in her first message so the team can work on the request.

For Daniel's inactive subscription, Support needs a way to identify the charge. He supplies either the email address associated with his Google Play account or his GPA order number, which appears on the Google Play receipt in the format GPA.xxxx-xxxx-xxxx-xxxxx. With one of those, the team can review the charge and his refund eligibility.